`metrics`, `variants` and `examples` are the three top-level fields marked required in `state.json`, the file that the hillclimb eval report tooling for Claude Platform passes from adapter to renderer. `metrics` lists what each example is graded on. `variants` lists the variants, and the baseline comes first. `examples` holds every row in the eval set.

```ts
{
  metrics: Metric[],    // REQUIRED
  variants: Variant[],  // REQUIRED - baseline first
  examples: Example[],  // REQUIRED
}
```